**The life of a memory entry in the Claude apps**

A memory entry is a piece of context that Claude keeps so later conversations can use it. It can be followed through four stages.

**Arrival.** Claude updates memory as you chat, and you can say "remember this" to save something directly. Memories can also be imported from other AI assistants. The transfer feature is experimental and still in active development.

**Change.** Everything Claude remembers is listed under **Topics**, reached through Settings > Your Claude by selecting "Manage" next to **Your memory** (Settings > Memory in the older layout). An edit made with the edit icon holds for every conversation afterward. An instruction given in chat to change or forget something applies to your next conversation.

**Copying out.** The same experimental transfer feature exports your Claude memory for backup or for migration to another service. Saved memory is also included in data exports.

**Removal.** Selecting "Delete" on a topic removes it, and individual memories can be deleted while memory is on. Deleting the conversation that produced an entry doesn't remove the entry.

An organization's settings can add an expiry. If it has a custom data retention period that covers chats, and the new unified Claude experience is on for it, that period governs memory too. What counts is the last update: an entry untouched for longer than the period is deleted, or parts of it are removed while the rest remains. Entries older than the policy aren't spared, and pausing memory doesn't suspend the rule. Project memory is the exception and is deleted when its project is deleted. As with chats, content flagged by Anthropic's trust and safety systems or required by law may be retained.